IG Group employees use Claude as a strategic advisor to identify blind spots in their work. One prompt cited in Anthropic's case study on the company is "If you were my coach, how would you critique this?" The case study says this practice proved invaluable for preparing executive communications, because it helps craft messages that resonate with specific stakeholders.